**The date `2026-10-21` in the legacy cost report request**

Two dates appear in Anthropic's sample curl call to the legacy Claude Enterprise cost report, `GET /v1/organizations/analytics/cost_report` in the Claude API. The value `2026-09-01T00:00:00Z` is the start of the cost range. The other, `2026-10-21`, sits in a header line:

```bash
-H 'anthropic-version: 2026-10-21'
```

That header is `anthropic-version`, and this endpoint treats it as optional. What the endpoint does require is a Claude Enterprise plan and a key scoped for `read:analytics`. The Usage and Cost Analytics API's `GET /v1/organizations/analytics/cost` is the choice for new work.